An Anthropic security analyst who wants to know "What are all the failed logins for this system over the past day?" can ask in natural language, and Claude runs the SQL. Any security-critical log can be queried this way. Behind the request is an agentic loop: an orchestrator directs sub-agents, which run queries in parallel, collect findings and combine them into an investigation summary. In the view of Jackie Bow, who leads the Detection Platform Engineering team, Claude writes precise queries much better than humans do. The feature is CLUE Investigate, part of Anthropic's CLUE platform.